**How do I get access to the self-hosted version of Claude Managed Agents?**

*We'd like to run Claude Managed Agents on our own server. Who do I ask? A colleague thinks our company may already have it.*

Access to self-hosted Claude Managed Agents is requested through your Anthropic account team, so contact them if your organization doesn't have it yet.

Your colleague's hunch is worth checking first. Access belongs to a Claude Console organization, and members of an organization that already has it can simply sign in to the Claude Console at https://platform.claude.com and switch to that organization. If you had the self-hosted documentation open before switching, reload the page afterwards.